Ingrid's chemistry homework helper sets a thinking configuration on every request. She has added a backup model for cases when the first declines for policy reasons, and she asks whether she must repeat that configuration for the backup.

Often she doesn't have to. In the Claude API's beta Messages API, an entry in the `fallbacks` list of a `/v1/messages` request has an optional `thinking` field for the attempt that uses that entry's `model`. It accepts `BetaThinkingConfigEnabled`, `BetaThinkingConfigDisabled`, `BetaThinkingConfigBetweenTools`, `BetaThinkingConfigAdaptive` or null.

With the `server-side-fallback-2026-07-01` beta header, leaving the field out means the attempt uses the request's `thinking`, provided the entry's `model` supports that thinking `type`. An entry this small inherits her setting under that condition:

```json
{ "model": "<substitute model>" }
```

If Ingrid wants a different configuration on the backup, she sets `thinking` in the entry, where it applies to that attempt only.